**Q: With CMEK on Claude Enterprise, is Claude completely cut off from members' computers and browsers?**

The restriction is narrower than that. Under customer-managed encryption keys (CMEK), the Computer access setting is off and can't be turned on. That setting lets Claude use a member's computer in cloud runs of scheduled tasks and in chats on the web or in the mobile apps.

It doesn't govern chats in Claude Desktop on that computer. Browser use is separate too: Claude in Chrome lets Claude use a member's browser, and you reach its setting from the Claude in Chrome item under **Organization settings** in claude.ai.